AI Fluency for Scientists (beta), a Claude Academy course, has learners create their own benchmark, a standard test that can be given to any AI model. The reason is that new models come out often, and their public scores say little about one scientist's work. A personal benchmark is repeatable and shows in minutes whether a new model is better at that work. Learners also decide in advance what they will do when it is.